`audit_log_export_started` and `audit_log_export_accessed` are the two activity types that cover audit log exports in the Claude API's compliance activity feed. The first is recorded when an export is initiated and has optional `from_date` and `to_date` fields, the start and end dates of the export range. The second is recorded when the export file is accessed or downloaded through its signed URL. To list the initiated exports, filter by type:

```
GET /v1/compliance/activities?activity_types[]=audit_log_export_started
```